**Q: I'm poking around riv2025-long-horizon-coding-agent-demo, and my impression is that the `agent-runtime` branch is throwaway and I shouldn't keep my own work there. Have I got that right?**

Yes. In Anthropic's riv2025-long-horizon-coding-agent-demo repository, where an autonomous agent builds apps from GitHub issues, `agent-runtime` is ephemeral. Its only purpose is to be the output target for the current build. The reset command removes it:

```bash
make reset
```

That command deletes `agent-runtime` in both places, the local clone and the remote, so pushing to the branch does not protect anything. The ONBOARDING.md guide puts it plainly: "Don't put anything you care about on that branch."